During review of a newsletter-drafting tool written in TypeScript, one engineer proposes adding `gpt-tokenizer` to measure each draft before Claude edits it. A colleague suggests `tiktoken` instead, and the thread turns into a comparison of libraries.

Neither is the right pick. Any estimate from `tiktoken`, `gpt-tokenizer` or a similar tokenizer is wrong for Claude models. `tiktoken`, for instance, is OpenAI's tokenizer; it undercounts Claude tokens by about 15-20% on typical text and by much more on code or non-English input.

For Claude, the tool to use is `count_tokens`, the Claude API endpoint at `POST /v1/messages/count_tokens`. The Anthropic TypeScript SDK reaches it through `await client.messages.countTokens({model, messages})`, and the number is in `.input_tokens` on the result. Put the draft in `messages` as a user message, and set `model` to the ID that will do the editing, such as `claude-opus-5-6`, because the count is specific to the model.